An airline loyalty-program team copies its usual Terraform provider block, `workspace_id` included, into a new configuration for organization-wide administration and pairs it with an Admin API key.

The Anthropic Terraform provider doesn't allow that pairing. An Admin API key is an organization-level credential, as is a federation or login token whose only OAuth scope is `org:admin`. A block using any of these can't set `workspace_id`, so the team trims it:

```hcl
provider "anthropic" {
  organization_id = "00000000-0000-0000-0000-000000000000"
}
```

The two token types differ in one respect. A login with only `org:admin` isn't tied to any workspace. A federation token with only that scope is tied to one, though `workspace_id` can't pin it. That workspace comes from its federation rule, or from the profile file's `workspace_id` when the rule covers all or several workspaces. To manage organization webhooks, it must be the organization's default workspace.